**Q: Our Slack workspace isn't connected to Claude Tag, and the old Claude in Slack app stopped answering me. I gather that applies even to a Pro account like mine?**

Yes, Pro accounts are included, and so are Max accounts. The Claude Code 2.1.334 changelog reports, under Claude Tag, that the remaining answers from the earlier Claude in Slack app were removed in workspaces not connected to Claude Tag. Most people now get a notice instead of an answer. The changelog says "most people", so the notice is the usual result and not one promised for everyone. The removal is stated for workspaces that lack a Claude Tag connection.